### The tool runner withholds unparseable input from tools

The beta tool runner in the Claude API's Python SDK, created with `client.beta.messages.tool_runner(..., stream=True)`, never calls a tool function on input that it cannot parse. When Claude's streamed tool input is unparseable, the function stays uncalled. The application learns of the problem through a `ValueError`, which is raised while the per-turn stream, the stream yielded for each turn of the runner, is being iterated.